**As far as I know, `context_management` on the Claude API means picking one strategy per request. We chose tool clearing and just live with the thinking buildup. Right call?**

You don't have to pick. In context editing (beta, header `context-management-2025-06-27`), `edits` is an array, and a single request can hold both thinking block clearing (`clear_thinking_20251015`) and tool result clearing (`clear_tool_uses_20250919`). Each one is configured independently. One rule applies when you use more than one strategy: `clear_thinking_20251015` must be listed first. So add the thinking entry in front of your existing tool entry rather than appending it. In the Python SDK, the argument looks like this:

```python
context_management={
    "edits": [
        {"type": "clear_thinking_20251015", "keep": "all"},
        {"type": "clear_tool_uses_20250919"},
    ]
}
```

To clear older thinking, replace `"all"` with something like `{"type": "thinking_turns", "value": 2}`.